After inheriting a repository, Jonas wants to see which hooks are set up in Claude Code and which event each one belongs to. He remembers drilling through several menu levels the last time he tried, just to look at a single hook.

The `/hooks` command is the place to look, and it became quicker in Claude Code 2.1.286, released September 30, 2026. That version changed `/hooks` to open straight onto a single list of your configured hooks, grouped by event. Viewing a hook went from three presses of Enter to one.

Jonas types this in his Claude Code session:

```
/hooks
```

He then finds the hook under its event heading in the list and presses Enter once to see it. If he still gets the longer path, `claude --version` shows which version he has installed.